**Reading an issuer entry line by line: terminal login fields in self-hosted Claude Managed Agents**

An issuer entry is the block under `auth.issuers` in the settings file that describes one OpenID Connect identity provider to a self-hosted Claude Managed Agents server. The entry below has the two extra fields that let developers log in from a terminal.

```yaml
auth:
  issuers:
    - name: okta
      issuer_url: https://login.example.com/oauth2/default
      audiences: [api://cma-server]
      roles:
        - group: cma-admins
          role: admin
        - group: "eng-*"
          role: developer
      login_client_id: 0oa1b2c3d4e5f6g7h8i9
      login_scopes: [openid, cma-server.access]
```

These `roles` entries aren't safe with providers that sign tokens for all their customers under one issuer URL, such as Google and GitHub Actions.

**`login_client_id`** ties the entry to an application that the administrator registered in the provider beforehand. It is a native ("public") application: it has no client secret, and it uses the authorization code grant with PKCE. Its redirect URI is `http://127.0.0.1/callback`, except with providers that need a different one.

**`login_scopes`** works together with `audiences`. It names the scopes that the provider needs before it issues a token whose `aud` claim appears in the `audiences` list, which here means `api://cma-server`. The field also governs renewal. With the list as shown, a developer whose token expired runs `cma-server-admin login` again. With `offline_access` added to the list, the `ant` CLI renews the token.

After adding the two fields, the administrator restarts the servers.

The same registered application has a second use. The console on the self-hosted server signs people in through it, although the console's sign-in has its own setup that still needs to be completed.